**Q: As the engineer on our MCP tunnel incident in Claude Enterprise, I've torn down everything on the cluster. Is cleaning up the connectors my job too?**

That step belongs to an Owner, meaning someone with the Owner or Primary Owner role. The Owner opens **Organization settings > Connectors** at https://claude.ai/admin-settings/connectors and removes each custom connector that points at the compromised tunnel's domain. Go by the domain when deciding which entries to remove. If this tunnel's connectors have already been removed, the Owner skips the step. The connectors come back later: archiving a tunnel is permanent, so once the replacement tunnel is set up, they are added again with new URLs.